For workspaces on Claude Platform on AWS that use Enterprise Frontier Safeguards (EFS, a beta offering), Anthropic deletes prompts and responses promptly. The deletion follows two events: the relevant response has been generated, and the prompts and responses have been written to the customer's bucket. That bucket is storage that the customer brings and in which the customer keeps its own data.